**Does the streaming guide for structured outputs match Claude Haiku 5.5?**

*I'm following Anthropic's "Streaming structured outputs" page while building on Claude Haiku 5.5. Should I expect what it describes?*

No. That page is written only for models later than Claude 5.5, so it doesn't describe Claude Haiku 5.5, Claude Mythos Preview or any other model numbered 5.5 or lower. One known difference is that structured outputs, meaning responses constrained to your JSON schema, stream in smaller pieces on Claude 5.5 and earlier than on later models. The main "Structured outputs" page has a similar spot to watch for: its note on citations with web search also covers only models later than Claude 5.5.